# Seeing where Claude Code usage went in VS Code

A VS Code user who wants to know which skill, agent, plugin or MCP (Model Context Protocol) connection accounted for recent Claude Code usage can get a breakdown for either the past 7 days or the past 24 hours. The same view reports cache misses, long context and subagents. Claude Code 2.1.174, dated June 12, 2026, added this usage attribution to VS Code's Account & usage dialog, which the `/usage` command opens.